# Sizing content at ingestion under preserved thinking

Long Claude API conversations accumulate tool results, documents and images, and an application eventually wants them to take less room. On models with preserved thinking (Claude Fable 5.2, Claude Mythos 5.2, Claude Fable 5.1, Claude Mythos 5.1, Opus 5.5+, Sonnet 5.5+ and Claude Haiku 5.5), the timing of that reduction decides whether earlier reasoning survives. Each `thinking` block carries a `signature` recording the messages before it, and the API requires the replayed conversation to match.

The client therefore has one opportunity to size a piece of content: ingestion, the moment before the first request that carries it. Output is truncated, images are downscaled and tokens are counted at that point. Once sent, the content is never modified. A log shortened before sending is simply the log; the same log shortened ten turns later is an edit that invalidates the thinking after it.

Trimming later is still possible, but it happens on the server. Context editing, which includes tool-result clearing and thinking clearing, and server-side compaction do not count as edits, because the check compares the conversation as the client sent it.

Images show both halves of the principle. Downscaling at ingestion is the preferred approach: when each image is small enough that the whole history is affordable, none has to be removed, and no other option is free of loss. The next best approach prepares for server-side trimming. An image that a tool generates or fetches is returned within that tool's `tool_result`, where context editing can clear it once it is old. The same image placed in a plain user turn is out of reach, since the server offers no way to prune it there.